**I thought every file attached to a Claude Managed Agents session needed an explicit mount path. Can I really leave it out?**

Yes, you can omit it. In a file resource, which is an entry in the session's `resources` array that mounts a Files API upload in the sandbox, `mount_path` is optional. Java and PHP spell it `mountPath`, while C# and Go use `MountPath`. A Python entry without it looks like this:

```python
{"type": "file", "file_id": file.id}
```

Without a path, the file is placed at `/mnt/session/uploads/<file_id>`. Do give the uploaded file a descriptive name, so the agent can identify what it is. Claude Managed Agents is in beta under the header `managed-agents-2026-04-01`.